A startup's tech lead already has Claude wired into GitHub through an open-source action and hears about a newer reviewing option. She asks whether the one she uses is going away and how the two differ. The Claude Code GitHub Action remains open source and available. Code Review, which Anthropic introduced for Claude Code on March 9, 2026, is the more thorough and more expensive option: it optimizes for depth by sending a team of agents to each pull request. Anthropic places the GitHub Action among the lighter-weight solutions. Her decision is a trade between depth and cost, and she can keep the GitHub Action if the lighter option suits her repositories.